**Finding a preparation script's output in CI logs**

Olu is debugging a pipeline that runs Claude Code with `claude -p --init`. His install script, registered as a `Setup` hook, echoes progress lines and writes errors to stderr, but none of that text shows up in the job log.

In non-interactive mode with `-p`, a `Setup` hook's stdout, stderr, and exit code reach the run's output in one form only: as `hook_response` events. Those events appear when the launch includes `--output-format stream-json --verbose`:

```bash
claude -p --init --output-format stream-json --verbose "run the linter"
```

After adding the flags, Olu searches the stream for `hook_response` events and reads what his script printed and which code it exited with. The exit code is informational here, because a `Setup` hook can't block and Claude Code continues on any value.